The AWS MCP Server, a managed server that connects agents to AWS through MCP, divides its capabilities by whether authentication is needed. Searching AWS documentation and retrieving service information require none. Three other activities do require it: executing AWS API calls, running Python scripts in a sandboxed environment, and following curated skills. For those three, the agent authenticates through the user's existing IAM credentials.